**What does `stop_details` hold on an ordinary Managed Agents turn?**

*Still learning this API. Every idle event in my test session has `stop_details` set to null. Is something broken, or does null just mean all is well?*

Nothing is broken. In Managed Agents, `stop_details` on the `session.status_idle` event is `null` for any turn that wasn't refused, so normal turns look exactly like that.

The inference runs one way only. A turn that wasn't refused has `null` details, but a refused turn can have `null` details too. When you see `null`, go on to read `stop_reason.type`, and treat the turn as refused if it's `"refusal"`. The full rule is that either `stop_details.type` or `stop_reason.type` being `"refusal"` marks a refused turn. These refusals are in beta for Managed Agents on the Claude API and Claude Platform on AWS.